**Knowing when a routine can be fired again**

An integration that triggers Claude Code routines too often within an hour will hit either the per-routine or the per-account fire limit. It does not have to guess how long to wait, because the rejection carries a `Retry-After` header showing when the limit window resets. That rejection is HTTP 429 with error type `rate_limit_error`, sent by the experimental routine fire endpoint, `POST /v1/claude_code/routines/{routine_id}/fire`. Routines are saved bundles of prompt, repositories and connectors on Claude Code on the web.